**Skipped browser actions still need an answer**

After a click fails, your application may leave the remaining browser actions of that turn unrun. Omitting their results makes the next Claude API request fail with `invalid_request_error`, so reply to them anyway:

```json
{
  "type": "tool_result",
  "tool_use_id": "toolu_01FkP8rTz6uYh2mNq4LsXw7v",
  "toolset_name": "browser",
  "is_error": true,
  "content": "Not executed: an earlier action in this turn failed."
}
```

The rule for the browser use tool (`browser_toolset_20260801`) is that each earlier `tool_use` for a member tool, executed or not, has a matching `tool_result`.